An aquarium-maintenance service gives each client's tank a place where its Claude Managed Agents keep long-term notes on water chemistry. Operations staff track these in a spreadsheet that someone updates by hand, and they want it to follow additions and retirements automatically.

Those places are memory stores, and they emit three webhooks: `memory_store.created`, `memory_store.archived` and `memory_store.deleted`. Subscribing to all three in Console under Manage -> Webhooks covers the spreadsheet's needs.

Do not assume that each `memory_store.created` matches a call from your own code. It fires for stores you create and also when an Anthropic-operated process clones one of your stores, so the handler should check whether it recognizes the ID before adding a client row. Re-archiving an archived store emits nothing, and a deleted store leaves no object to fetch. Individual memories emit no webhooks, so tracking per-memory changes means polling the memory-versions endpoints.